**Q: Once my app has joined, where do I read things like the session's ID and who the host is? This is the Zoom Video SDK on Linux.**

Those details are on `IZoomVideoSDKSession`, the session object that the root `IZoomVideoSDK` singleton returns from `getSessionInfo()`. The Zoom plugin's video-sdk skill, kept in Anthropic's knowledge-work-plugins repository, shows four getters for session information: `getSessionName()`, `getSessionID()`, `getSessionPassword()` and `getSessionHost()`. In the skill's example, each result is stored in a `const char*`. The two you asked about are `getSessionID()` and `getSessionHost()`.

```cpp
IZoomVideoSDKSession* session = video_sdk_obj->getSessionInfo();

const char* sessionName = session->getSessionName();
const char* sessionID = session->getSessionID();
const char* sessionPassword = session->getSessionPassword();
const char* sessionHost = session->getSessionHost();
```